# What Claude Code 2.1.333 changed about files, images and tracing

Four changes in Claude Code 2.1.333 are compared here by what each one touches and what now happens.

| Area | Behavior from 2.1.333 |
|---|---|
| Artifact tool asset uploads | Files of up to 32 MiB are accepted; the earlier limit was 20 MiB. |
| Compaction | Uploaded files, downloads and saved tool results are no longer re-attached afterwards. |
| Images the API refuses for size and lists | Only the listed images are removed, and they stay removed on later turns. |
| Code Mode | It is available in sessions that have OpenTelemetry tracing on. |

The compaction and image changes both leave material out of the conversation, but for different reasons. Compaction simply stops bringing back uploads, downloads and saved tool results once it has run, and Claude can read them again when it needs them. The image change is a recovery from an API refusal. It applies when the API rejects images because of their size and names which ones. Claude Code takes out just those images, and the removal persists through the following turns.

The Artifact change raises a per-file ceiling by 12 MiB. A 25 MiB asset was over the old 20 MiB limit and is within the new one.

Code Mode is the feature whose code makes tool calls. Besides becoming usable with OpenTelemetry tracing enabled, it now produces separate spans for each tool call that its code makes.